Permission policies in Claude Managed Agents come in three types: `always_allow`, `always_ask` and `auto`. With `auto`, the server evaluates each tool call and then runs it, denies it, or pauses for approval. The launch-your-agent reference warns that `auto` is not a human checkpoint, and says to keep `always_ask` on anything a person must review. A policy is written on a tool's config like this:

```json
{"name": "bash", "permission_policy": {"type": "always_ask"}}
```